Some tasks can only be finished by finding a way through a visual interface. Others mean visiting a website, browsing the internet, or working with an application on the desktop. Claude handles these kinds of jobs through Computer Use, a set of tools built by Anthropic that connects Claude to a full desktop environment. For a need that involves web browsing or desktop programs, Computer Use is the Anthropic application that fits.